TeX Live is the typesetting system in cloud sandboxes of Claude Managed Agents (beta), offering the commands `pdflatex`, `xelatex` and `latexmk`. For processing PDF files, these Anthropic-hosted Linux containers include `qpdf` and the Poppler utilities `pdftotext` and `pdftoppm`. Python code can use the pypdf library, which is pre-installed only for the default `python3` interpreter (Python 3.11). The set applies to `cloud` environments.